The `usage` object on an Anthropic PHP SDK response exposes `cacheCreationInputTokens` and `cacheReadInputTokens`, and these are the two fields for verifying prompt cache hits. They are read after a request that was marked for caching with `cacheControl`. In the snippet, `$message` is the value returned by `$client->messages->create(...)` for such a request.

```php
echo "created: {$message->usage->cacheCreationInputTokens}\n";
echo "read: {$message->usage->cacheReadInputTokens}\n";
```